Arjun, a site reliability engineer at a food delivery company, relabels several connected AWS buckets with a loop. He worries that he paired an ID with the wrong label, and he has been checking against a hand-kept spreadsheet.

The response to each call can settle it. Update External Storage, the Claude API's beta endpoint for renaming External Storage (a bucket in the organization's own cloud account), returns an object with a `provider_config` field. In an example response for an AWS bucket, it contains four values:

```json
"provider_config": {
  "account_id": "111122223333",
  "bucket_name": "acme-safety-retention",
  "region": "us-east-1",
  "type": "aws"
}
```

Arjun prints `account_id`, `bucket_name` and `region` beside the returned `display_name` for every call, and compares the pairs. A wrong label is corrected with another `POST /v1/organizations/external_storage/{external_storage_id}`.